**I'm new to the Claude Tag API and trying to get Claude into one of our Slack channels. The setup call says 404, but I can see the channel in Slack. What am I missing?**

Your seeing the channel isn't enough. In this beta API for Claude Enterprise organizations, the Set Up Slack Channel request confirms four conditions first, and returns `404` if one fails. Check them in Slack:

1. The channel is in the workspace.
2. The channel isn't archived.
3. The channel is visible to Claude's Slack app.
4. The workspace has the app installed.

The last condition changes if your organization owns the workspace through a Slack Enterprise Grid. In that case, the app must be installed on the Grid.